**Q: I assumed the Compliance API's chat file metadata endpoint only works for chat attachments. A project's attachments endpoint gave me a `project_file` id. Where do I look that one up?**

Use the same endpoint. `GET /v1/compliance/apps/chats/files/{claude_file_id}` in the Claude Compliance API also accepts the id of any `project_file` that a project's attachments endpoint returns, even though the path contains `chats`.

The `claude_file_id` path parameter is a string holding a tagged ID, such as `claude_file_abc123`. Put the project file's id in that position of the path, exactly as you would for a file attached to a chat message. One difference shows up in the response: `purview_sensitivity_labels`, the field for Microsoft Purview sensitivity labels, is always null for a project file.